**Questions and answers on the review-reputation skill's example report**

These answers describe the worked report for the sample business Okonkwo Mechanical, which comes with the review-reputation skill in the small-business plugin of Anthropic's knowledge-work-plugins repository.

**In what order does the report run?**
It opens with the headline rating for a 90-day window compared with the prior 90 days. After that come sources pulled, themes, reviews needing a response, quiet customers and, last, "Do these three things this week."

**Does it read only public reviews?**
No. Alongside 14 Google reviews from an export and 6 Yelp reviews read from the web, it counts 2 PayPal disputes, 9 HubSpot tickets and 11 Gmail threads. Shopify orders are shown as "not connected."

**Is there one overall star rating?**
There is not. Google's 4.3 (34 reviews, down from 4.6) and Yelp's 4.0 (11 visible reviews) are reported apart, since the two sites represent separate populations of reviewers and are not averaged.

**Which reviews get a draft reply?**
The unanswered ones do, listed from oldest to newest, whether negative or positive. In the example these are a three-star, a one-star and a five-star review. Each draft is in the voice of the owner, Ray Okonkwo, and ends with "Post this, edit it, or skip it?" He approves them one at a time.

**Why is a once-a-year customer missing from the quiet list?**
The list compares each customer's current gap with their rhythm, which is their own median gap between jobs, so annual customers are not listed as quiet. Those who do appear are ranked by lifetime spend, with columns for normal rhythm, current gap, lifetime spend and a note. M. Alvarez, for instance, normally books every 6 weeks and has been away 5 months.